**Q: Netomi just calls a frontier model on each page view, doesn't it?**

It doesn't. Founder and CEO Puneet Mehta explained that the latency and economics of frontier models weren't designed for continuous reasoning at the speed and scale of the web. He said Netomi was bringing ADX, its Agentic Digital Experience product, to one of the largest banks in the world, whose website alone receives more than 10 billion visits a year, each producing a steady stream of signals. Netomi optimized when and how a frontier model reasons so that it isn't working through the bank's entire business context every time something changes.